Fatima, who licenses her company's knitwear pattern booklets, reported a Claude user to Anthropic for copying one of them. The answer came back and it was not the outcome she wanted. She is now searching the web for some way to get a second look.

The information she needs is already in her hands. When someone files a copyright report with Anthropic and disagrees with the decision, the decision notice that Anthropic sent them explains the review options available to them. Fatima should reread that notice and follow what it lays out.

Her path differs from the one for the person on the other side of a report. A Claude user whose content or account was acted on submits an appeal or, where available, a counter-notification. As the filer, Fatima looks to her decision notice for her review options.